# Worked example: a file argument arrives without `upload` declared

An MCP server connected to Claude advertises `upload` for the experimental `io.modelcontextprotocol/files` extension. Its tool `save_to_folder` has a file argument, meaning an argument that takes a user's file. A `tools/call` request of MCP revision 2026-07-28 arrives.

**Step 1: read the declaration.** The server checks `params._meta` on this call, as it does on every call. A request can declare `upload`, `download`, both, or neither, and this one declares only `download`:

```json
{
  "io.modelcontextprotocol/clientCapabilities": {
    "extensions": {
      "io.modelcontextprotocol/files": { "download": {} }
    }
  }
}
```

A request of an older revision would count as declaring neither. An unknown value in a `revision` field would mean treating the extension as not declared.

**Step 2: inspect the argument.** Its `size` is above 0 and it has no `data`. That field is where the extension carries a file's bytes inside the call, and Claude doesn't send it in a call that declares `upload`.

**Step 3: refuse.** All the conditions hold: the server advertises `upload`, the call doesn't declare it, and the file has a size but no bytes. The tool doesn't run, and the server returns error `-32021`, shown here without `jsonrpc` and `id`:

```json
{
  "error": {
    "code": -32021,
    "message": "This app can't send files to this connector, so the tool didn't run.",
    "data": {
      "requiredCapabilities": {
        "extensions": { "io.modelcontextprotocol/files": { "upload": {} } }
      }
    }
  }
}
```

The `data.requiredCapabilities` member names the missing capability. Because the call uses revision 2026-07-28, the error goes out as a JSON body with HTTP status `400`.